A call center manager at a wholesale supplier asks a practical question: when a buyer is stuck on the order form, how does the agent find that buyer's page among all the others? The Form Completion Assistant guide in the partner-built Zoom plugin, part of Anthropic's knowledge-work-plugins repository, uses a PIN that the customer shares with the agent. Its quick start listens for the Zoom Cobrowse SDK's `pincode_updated` event on the session. The handler writes `payload.pincode` into the page and reveals a help widget that reads "Share this PIN with your support agent:".

```javascript
session.on("pincode_updated", (payload) => {
  document.getElementById("pin-code").innerText = payload.pincode;
  document.getElementById("help-widget").style.display = "block";

  // Optional: Auto-dial support or show phone number
  showSupportContact(payload.pincode);
});
```

The `session` object comes from the callback of `ZoomCobrowseSDK.init`. The `showSupportContact` call is marked optional.